An append-only conversation is one in which nothing already sent gets altered. Getting Messages API code into that shape for Claude Sonnet 5.6 begins with two steps. First, check the code for edits to earlier turns. Second, replace each edit that turns up; instructions or tools, for example, can be changed without an edit. When a product such as the Claude Agent SDK manages the history, there might be nothing to change. The work matters because Sonnet 5.6 returns a 400 error by default if content before a returned thinking block differs.